The LSEG Connector, which its Claude marketplace listing describes as giving real-time access to London Stock Exchange Group's financial market data, includes foreign exchange (FX) tools whose names start with `fx_`. The listing shows four of them:

```
fx_spot_price
fx_forward_price
fx_forward_curve
fx_vol_surface
```

Their names point to spot prices, forward prices, forward curves and volatility surfaces.